Deletion after an object is 28 days old, then permanent removal at least a day later: this is the sequence that each object of Sealed Safety Data (prompts, responses, and model reasoning that Anthropic encrypts in its own format) goes through when the customer's bucket is on Google Cloud Storage. The condition is that the bucket serves as customer-owned storage for Enterprise Frontier Safeguards (EFS), which is in beta. The mechanism that carries out both steps is the bucket's own lifecycle rules.